A developer charting run times for a document-translation service on Claude Managed Agents notices that one session reports two different working durations. She suspects a bug, since both fields are named `active_seconds`.

Both values are correct, because they measure different things when threads run concurrently. `usage.active_seconds` is the time during which at least one thread was running, with overlap between concurrent threads counted once. `stats.active_seconds` sums the time of each thread.

Suppose two threads run side by side for the same 60 seconds. `usage.active_seconds` counts 60, while `stats.active_seconds` counts 120.

For a chart of how long the session was busy, she should read `usage.active_seconds`. For a chart of the total time put in across all threads, `stats.active_seconds` is the matching field.